A short ordered sequence of steps on an html-plan page needs no special `doc-` element. Authors using the html-plan skill (anthropics/claude-plugins-community on GitHub) write each step as a `<div class="card">` with a heading like `1 · Reader` and a `<p>` of text, then wrap the set in `<div class="cols">`:

```html
<div class="cols"><div class="card"><h4>1 · Reader</h4><p>…</p></div>…</div>
```

The skill's blocks reference calls these plain cards and recommends them when there are only a few steps.